Adding an approval check to a `send_email` tool stops unapproved emails, yet it does not put a limit on the loop itself. In a Go application that uses the Claude API's beta tool runner (`BetaToolRunner`), a handler that refuses a call returns an error, which reaches Claude as an error `tool_result`. Bounding the tool use loop is a separate job, so developers keep `MaxIterations` set alongside the approval gate.